**Q: My domain is allowlisted, but when my MCP App opens a link automatically a few seconds after loading, Claude doesn't open it directly. What am I missing?**

The missing piece is user activation. Even for a Connectors Directory connector with the destination in **Allowed link URIs**, Claude bypasses the **Open external link** modal only when the `ui/open-link` request follows a real user gesture in your app, such as a button click. Requests sent programmatically, on a timer, or after the browser's activation window has expired don't get the bypass. The browser requires a gesture to open a new tab, and in those cases the user's confirmation click on the modal supplies it. Send the request promptly from a click in your app instead of on load.